Downstream code that passes Claude's tool arguments straight to a function depends on two things: a call has to be present, and its inputs have to fit the `input_schema`. The Claude API guarantees both when a request sets `tool_choice` to `{"type": "any"}` and marks the tool definitions with `strict: true`, the setting for strict tool use. Model choice limits this pattern. Claude Fable 5.2, Fable 5.1, Mythos 5.2, Mythos 5.1, Opus 5.6, Opus 5.5, Sonnet 5.6 and Sonnet 5.5 give a 400 error for `any`, while other models, including Claude Opus 5, accept forced tool use.